A long, realistic-looking insurance document with invented figures sits among the cost optimization assets of Anthropic's claude-cookbooks repository on GitHub. It sets out how a fictional insurer, Acme Insurance, adjudicates auto claims, with percentage thresholds, payment caps, filing deadlines and coded denials. Because these numbers and codes are sample data, they describe no actual insurer's practice and are not insurance rules anyone should apply. The file is `cost_optimization/assets/policy_manual.md`.